BigQuery and Snowflake are the two data warehouses with connection guides in Claude Tag. They differ in how they are added. BigQuery carries the (custom) mark, which means it does not appear in the **Add a connector** list, and an admin adds it with **Custom connector** while following the Connect BigQuery guide. Snowflake has no such mark and is set up with its own guide, Connect Snowflake.